**Q: Every time a new team joins, I spend an afternoon clicking through the Claude Console. Can any of that be scripted?**

Yes, with the Admin API. It exposes Claude Console organization controls as REST endpoints under `/v1/organizations`. You can invite users, set their roles, create workspaces and add members to them, audit the organization's API keys, provision service accounts for automation such as CI, and read rate limits.

Doing these steps by hand in the Console leaves no record and stops scaling once you have more than a few teams. The same Admin API calls run unchanged in a provisioning script or in a scheduled audit job. The Anthropic Python SDK wraps the endpoints as `client.beta.organization`. The Admin API works for organizations and isn't available for individual accounts.